A tool that a developer defines and runs for Claude may take a long time to finish. The Claude API lets the application reply to such a call early, sending a `tool_result` block while the operation is still in progress and delivering the output afterward. The standard agentic loop, in which each tool's output is returned in the next request, has to be modified for this. The optional feature is called async tools.